**Q: A sender's display name shows up cut off with an ellipsis in my TypeScript Agent SDK app. I thought `origin.name` was passed through untouched?**

Claude Code normalizes it. On a `peer` origin, which marks a message from another Claude Code agent, `name` is the sender's display name after several cleanup steps. Claude Code strips Unicode control, format, surrogate, and line or paragraph separator code points. It then trims the result and caps it at 64 code points with an ellipsis.

A name that is still longer than 64 code points after stripping and trimming is therefore shortened, as you saw. The `name` field requires Claude Code v2.1.205 or later.